**Q: When an MCP tunnel request fails on Claude Platform, I go straight to my MCP server's logs. Is that the right habit?**

That starts at the wrong end. With MCP tunnels on Claude Platform (research preview), a request can fail at one of three layers, and the recommended order of diagnosis is:

1. The outbound connection from your side to the tunnel edge.
2. The inner TLS, meaning the TLS connection from Anthropic to your proxy.
3. Routing and IP validation from the proxy toward the upstream MCP server.

Your MCP server sits behind the third layer, so confirm the first two before digging into it. For the first layer, begin with the cloudflared logs. For the second, look for `tls handshake failed` in the proxy logs. For the third, look for `no route for host` or `IP validation failed`.